**Capturing design constraints in a project file**

How a system is built, and which constraints new code must respect, can be written into a project's CLAUDE.md. Anthropic's guide "Scaling agentic coding across your organization" gives three such entries for its sample project, Project Feline: jobs are managed through Redis queues, every external API call must have retry logic and timeouts, and database queries should rely on connection pooling to perform well. The example groups them under `## Architecture Notes`.